Daniel, a data engineer, is signed in to Google Cloud on his laptop and expects that to cover the Linux server that holds his pipelines. In an SSH remote session in Claude Desktop on third-party (3P), though, Claude Code runs on the server. With Claude Desktop 20.12914.0 or later and a Linux or macOS host, some Google credential kinds need their own sign-in there.

If the configured kind is gcloud sign-in, or an in-app Google sign-in that isn't passed to the host, Daniel runs this once in a terminal on the server:

```bash
gcloud auth application-default login --no-launch-browser
```

If the configured kind is a Google credentials file instead, the server needs a credentials file at the same place below his home directory as on his laptop. A file that isn't below the home directory on the device is refused at session start.